**Our general counsel wants to know whether Claude would suit our department. Who do we even talk to?**

Anthropic's guide "Claude for the legal industry" gives two routes for exploring how Claude fits a law firm or a legal department. The first is to visit Anthropic's legal solutions page. The second is to contact your Anthropic account team at sales@anthropic.com. Both routes apply to firms and to in-house departments alike, since the guide addresses "your firm or legal department" in the same invitation. For reading before that conversation, the guide also lists the legal tutorials on Claude.com, the Claude skills catalog, and the open-source legal plugins repository on GitHub.